**I'm brand new and have barely touched AI tools. What's the first hands-on thing the AI Capabilities and Limitations course asks for, and can I even do it?**

You can. The opening exercise in Claude Academy's AI Capabilities and Limitations course is called "Mapping Your Current AI Use". It asks you to write down 4–6 tasks that you actually used AI for in the last two weeks. People who haven't used AI much yet list tasks they would like to use it for instead, so that version is yours.

Keep the list once it's written. It is the foundation for every exercise that follows in the course, and you come back to it in every lesson.